**Which events fire when a Managed Agents session hits its spend cap, and in what order?**

On the Claude Managed Agents (beta) event stream, reaching the session budget produces this sequence:

1. `session.thread_status_idle` arrives as each thread pauses, with `stop_reason` set to `budget_reached`.
2. `session.usage` reports cumulative usage and list cost (spend priced at public list rates).
3. `session.status_idle` follows with `stop_reason` `budget_reached`.

The usage event always comes immediately before that session-level idle event. When the session has open workflow runs, each one that isn't already idle also receives a `workflow_run.status_idle` event.